`agents.create()` in Claude Managed Agents belongs in one-time setup. Placing it at the top of each script run, or inside a function that runs per request or per cron tick, is an anti-pattern with three costs: orphaned agent objects accumulate, each invocation pays create latency, and the versioning model is defeated. The remedy is to hoist the call out and persist the agent ID, as in this Python SDK handler:

```python
def handle_request():
    # AGENT_ID was persisted during setup; no agents.create() here
    return client.beta.sessions.create(
        agent=AGENT_ID,
        environment_id=ENVIRONMENT_ID,
    )
```